**The AI-generated images limitation, stated briefly**

The AI-generated images limitation says that Claude vision cannot determine whether a picture was made by AI. It covers all Claude models, Claude Opus 5.6 included. A developer can still put the question in a prompt, but the reply might be incorrect. For that reason, detection of fake or synthetic images should not be built on Claude's answers.